An app can be listed on Zapier and still be unable to do what a business owner wants, because the particular trigger or action required by the use case is missing. Claude's instructions for that situation are to treat the result as no match, tell the owner plainly, and move to the next discovery step, which is looking for the vendor's documented API. The rule comes from the discovery process of the build-connector skill in Anthropic's Small Business plugin.